Oluwaseun writes the test suite for a recipe app that calls Claude from Python. His fixtures build fake response objects, and he is tired of spelling out an empty value for every field that is allowed to be blank. The app still uses version 0.8.0 of the Anthropic Python SDK.

The change that concerns him shipped in the next release. Version 0.9.0 of the Anthropic Python SDK, released on 2024-01-08, added a `None` default value to nullable response properties. A nullable property is a field of a response object that may hold no value, and since that release such a field defaults to `None`. After upgrading to at least 0.9.0, Oluwaseun can rely on that default in his fixtures. The change was described for nullable response properties only, so he should not expect it on other fields.